A release coordinator at a small tools company built a spreadsheet that subtracts weeks from a guessed release day to estimate Model Context Protocol (MCP) deadlines. She counted each month as 30 days, and now a colleague's estimates disagree with hers by several days.

The spreadsheet isn't needed, because the exact dates are published. MCP release managers post the milestone dates for each specification release on the releases page at https://voting.modelcontextprotocol.io/p/releases. They do this at the start of planning, which begins 8 months before the release.

The intervals between milestones are measured in calendar months, so counting 30-day blocks is the wrong method for figures such as 2.5 months for soft freeze or 1 month for hard freeze. She can copy the published dates from the releases page into the team calendar once planning for that release has started.